find-keywords is a skill in the Claude marketplace plugin Keyword Research for Etsy. It finds Etsy keywords and tag ideas for a product. According to the plugin's listing, it supplies estimated searches and competing listings when the user is signed in. The skill is intended for research that happens before a listing is written, and also for research where no listing is written at all.